Spotify's background coding agent, built with the Claude Agent SDK, handles complex migrations that were previously challenging to automate. Anthropic's case study gives three examples of this work. The agent converts Java AutoValue classes to Records, manages framework upgrades that include breaking changes, and makes configuration updates that require awareness of the codebase. It runs inside Fleet Management, Spotify's framework for applying changes across many repositories.